**Q: I've done license audits for years and remember GPL-2.0-only clashing with Apache-2.0. Does the ip-legal `/oss-review` skill see it that way too?**

A: It does. Anthropic's `/oss-review` skill, in the claude-for-legal ip-legal plugin, describes GPL-2.0 only plus Apache-2.0 as historically a known incompatibility. It also tells Claude to check combinations of MPL, EPL and GPL carefully. In the skill's classification, Apache-2.0 is permissive, MPL-2.0 and EPL are weak copyleft, and GPL is strong copyleft. Incompatible combinations are one of five failure modes that the skill has Claude call out in a section at the top of the review memo, which is a draft for attorney review.